Fraudulent concealment appears among the intentional torts in the element templates of the claim-chart skill, which belongs to Anthropic's litigation-legal plugin. Its baseline has five elements: concealment or suppression of a material fact; a duty on the defendant to disclose; intent to defraud, described as concealing with the purpose of inducing reliance; a plaintiff who was unaware and would not have acted as it did with knowledge; and damages. The list is a baseline only, and the pattern jury instruction or governing statute in the user's jurisdiction controls.